# Prompt Caching Vocabulary for the Claude API

Five terms cover most conversations about prompt caching with the `anthropic` Python SDK.

**Prompt caching.** This Claude API feature caches large context, for example a long system prompt or a document, so that sending it again costs less. Savings reach up to 90%.

**Prefix match.** The cache matches on the prefix, meaning the leading part of the request. Changing a single byte anywhere in that prefix invalidates everything that comes after the change. Three habits follow from this rule: keep the system prompt frozen, list tools in a deterministic order, and think carefully about where volatile content is placed.

**`cache_control`.** This is the setting that turns caching on. Its basic value is `{"type": "ephemeral"}`, and it can appear at the top level of a request or on individual content blocks.

**Automatic caching.** This is the recommended mode. `cache_control` is passed as an ordinary argument beside `model`, `max_tokens`, `system` and `messages`, and the last cacheable block of the request is cached. No block needs its own annotation, and `system` may remain a plain string:

```python
import anthropic

client = anthropic.Anthropic()

response = client.messages.create(
    model="claude-opus-5-6",
    max_tokens=16000,
    cache_control={"type": "ephemeral"},
    system="You are an expert on this large document...",
    messages=[{"role": "user", "content": "Summarize the key points"}],
)
```

The alternative, manual cache control, puts the same setting on chosen blocks when finer control is wanted.

**TTL.** Time-to-live is how long a cache entry lasts. An entry marked `{"type": "ephemeral"}` with no `ttl` key gets the default, which is 5 minutes.